**Cheapest path to a test Activity Feed? I only need to try out my event parser.**

Use a standalone Claude Console test organization; Claude Enterprise isn't required for testing only the Compliance API's Activity Feed. An organization admin enables the Compliance API on an eligible organization and then queries the feed with a new Admin API key. Create the key after enabling, because it carries the `read:compliance_activities` scope only if created while the Compliance API is enabled.

To check eligibility, open the Compliance page in Claude Console at `platform.claude.com/data-controls/compliance`. A page-not-found error, or a page without the **Compliance API** section, means that the organization is not eligible for self-service enablement.